**"Break a workflow down into steps": start small**

"Break a workflow down into steps" is lesson 16 of AI Fluency for Scientists (beta) on Claude Academy, and it takes 5 minutes. It advises people who are getting started with AI to focus on small, well-defined steps and to build up to more ambitious goals as their skills develop. The lesson adds that a single step is easier to quality-check than a long and complex workflow.